An operations analyst, Ingrid, works in a web-based file manager where the rename option appears only after pressing the secondary mouse button on a file. She wants her browser agent to do the same.

The Claude Messages API's browser toolset has a `right_click` tool for this, with input type `BrowserRightClickInput`. It right-clicks either at a viewport coordinate or on an element identified by reference.

The API describes a coordinate as a point in viewport pixels, in the same frame as a full-viewport screenshot, with `x` measured from the left edge and `y` from the top:

```json
{"type": "coordinate", "x": 240, "y": 310}
```

An element reference comes from an earlier `read_page` or `find` result:

```json
{"type": "ref", "ref": "ref_7"}
```

Either kind of location lets `right_click` act on Ingrid's file.